A server that does nothing except call a cloud API brings its user no benefit by running on their machine, and packaging it locally leaves the developer with local-security work that serves no purpose. For that reason such a server is a poor fit for MCPB, the bundle format for local MCP servers. The phrase "a remote server wearing an MCPB costume" is how the build-mcpb skill in anthropics/claude-plugins-official labels this mistake.